**A teammate at another company attached their CMEK key in three clicks. We're on Legacy ZDR. Same clicks for us?**

You have two more. In an organization with legacy zero data retention (Legacy ZDR), the **Encryption key** setting stays hidden at first. On the Claude Console's Data retention page, select the workspace and then select **Standard data retention**, which makes **Encryption key** appear so you can choose your customer-managed encryption key (CMEK).

The second addition comes after **Save**: you click **Accept** on the data retention terms. These steps fit a general prerequisite of CMEK on Claude Platform, which is a workspace that retains data. Attaching the key can't be undone, so settle on both the workspace and the key beforehand.